Paged during his on-call shift, Samir knows he will later have to write up the incident, and he would rather collect the record while he investigates.

When Anthropic announced artifacts on June 18, 2026, it suggested one for SRE (site reliability) and on-call engineers. An artifact is a live, shareable web page built by Claude Code, and here it serves as an incident page that grows during the investigation and becomes the postmortem. The sample prompt is:

```
Turn this incident into an artifact — timeline, suspect commits, error spike from our monitoring — and republish as I work through it.
```

Samir's manager has a suggestion of her own on Anthropic's list, a page of what actually shipped, built from the merged PRs:

```
Build an artifact of what merged on my team this week from the PRs, grouped by project.
```